The office network at a logistics company permits only a short list of outside addresses. Staff there can reach their servers over SSH, yet SSH remote sessions in Claude Desktop fail with download errors, and the network administrator has been checking the servers in vain.

The failed download is on the device, not the host. These errors mean that the computer running Claude Desktop couldn't download the remote server, marked `(server binary)` in the message, or the engine, marked `(cli archive)`. If the network blocks `downloads.claude.ai`, the administrator allows that address.

When allowing it isn't possible, there is an alternative with a condition: if the SSH hosts run Linux on x64 or arm64, install Claude Desktop with the offline installer.